Claude Code, in Anthropic's Founder's Playbook, is the tool that helps a Scale-stage startup quickly spin up native integrations. The integrations connect to the data pipelines, project management tools and other systems that the startup's target users depend on. The guide's reasoning is that the more integrations a startup offers, the more surface area a customer has to construct workflows that rely on the product.